**Events that start a clock in the clinical-trial-protocol template**

Several obligations in FDA-Clinical-Protocol-Template.md, the template for NIH-funded Phase 2 and 3 trials in the clinical-trial-protocol skill of Anthropic's anthropics/healthcare repository, are tied to a triggering event. The events below need not happen in this order.

**Completion of the primary endpoint.** In the customizable example text, other researchers may request the study data a specified number of years after this point, from a named person, awardee institution or data repository. The same example says the trial will be registered at ClinicalTrials.gov, its results information will be submitted there, and every attempt will be made to publish in peer-reviewed journals.

**Acceptance of a manuscript.** The NIH Public Access Policy, as the example describes it, requires final peer-reviewed journal manuscripts arising from NIH funds to be submitted to PubMed Central, a digital archive, upon acceptance for publication, so that the public has access to the results.

**Submission of the Federal Financial Report (FFR).** NIH grantees must keep records for three years from this date.

**Last approval of a marketing application in an International Conference on Harmonisation (ICH) region.** The example keeps study documents for at least 2 years afterwards and until no marketing application is pending or contemplated in an ICH region.

**Formal discontinuation of clinical development.** As the alternative, the example keeps documents until at least 2 years have elapsed since development of the study intervention was discontinued. Either period is extended if local regulations require it.

When retention periods differ, section 10.1.9.2, "Study Records Retention", settles the matter: the protocol specifies how long the investigator keeps all study records, and the investigator should follow the most conservative rule, the one with the longest period.